**Q: My agent should search only a couple of trusted sites but fetch almost anything. Can Claude Managed Agents be strict for one tool and loose for the other?**

It can, because `web_search` and `web_fetch` each carry their own list. `allowed_domains` makes the listed hosts the only ones a tool can reach, and `blocked_domains` names hosts it can never reach. The two fields are mutually exclusive on a single entry, but nothing requires both tools to use the same kind:

```json
{
  "type": "agent_toolset_20260401",
  "default_config": { "permission_policy": { "type": "auto" } },
  "configs": [
    { "type": "web_search", "name": "web_search", "enabled": true, "allowed_domains": ["docs.example.com", "arxiv.org"] },
    { "type": "web_fetch", "name": "web_fetch", "enabled": true, "blocked_domains": ["ads.example.com"] }
  ]
}
```

Organization domain restrictions, and `allowed_hosts` under `limited` networking, still apply on top of these lists.